**Finding agent products that support Agent Skills**

Agent Skills is an open standard, and its documentation site, agentskills.io, has a page for anyone who wants to know which products work with the format. The page is titled Client Showcase, and it describes its contents in one line: "Agent products that support the Agent Skills format."

To look up a product:

1. Open https://agentskills.io/clients in a browser.
2. Confirm that the heading reads Client Showcase. A "client" on this page is an agent product that supports the Agent Skills format.
3. Find the two options labeled **Shuffle** and **Alphabetical**. When you already have a product name in mind, **Alphabetical** is the natural one to choose.
4. Look through the entries for the agent product that you use or are considering.

Suppose a developer has written a skill in the Agent Skills format and a teammate asks which agent products support that format. The developer can answer by sending the link https://agentskills.io/clients, since a list of such products is what the Client Showcase provides.